Someone applying for a technology job in humanitarian work asks what such a team does all day. Kristy Crabtree, who leads technology for programs globally at the International Rescue Committee (IRC), described the arrangement in a Q&A with Anthropic.

According to Crabtree, technical units at IRC headquarters drive the organization's global practice areas: malnutrition, immunization, contraception, cash assistance, anticipatory action, early education, infectious disease control, violence prevention, social work and crisis. Her Technology for Programs team works with the global practice leads on priority projects. These are projects that have identified some way technology can help drive, deliver, measure or scale the program. The IRC's Claude pilot in Burkina Faso, which turned frontline health data into offline dashboards, is the example she gave of this work.